**Worked example: rescheduling a gym class through the Claude API**

A member types: "Move me from Tuesday spin to any Thursday evening class with space." The developer sorts the pieces of this request by asking one thing of each: does it require something Claude cannot do from text alone?

1. *Which Thursday classes have space?* The answer lives in the gym's booking database and changes by the hour. It was never in the training data, so a tool must fetch it.
2. *Changing the booking.* This is a side effect. Claude could write "you are now booked for Thursday", yet the record stays as it was until a tool updates it.
3. *Identifying the chosen class.* The first prototype let Claude reply in prose and pulled the choice out with a pattern like `class (\d+)`. Needing a regex to recover a decision shows that the decision belongs in a tool call. With a tool schema naming the fields, Claude's choice arrives as a JSON object of guaranteed shape, for instance these arguments to the gym's own `move_booking` tool:

```json
{"from_class": "tue-spin", "to_class": "thu-yoga"}
```

All three steps involve an existing system, and tool use is what links the member's everyday sentence to the database that fulfills it. The same holds for internal APIs and filesystems.

Since the booking rules and data are the gym's own, the right kind is a user-defined client tool. The developer writes the schemas for `list_classes` and `move_booking`, executes each call when a `tool_use` block arrives, returns a `tool_result` block, and drives the loop for as long as `stop_reason` is `"tool_use"`.